**The "setup issues" startup line in Claude Code**

The "setup issues" line was a message that Claude Code displayed under its logo at startup. Version 2.1.183, released June 19, 2026, removed it. The release pointed to two other ways of seeing configuration issues: running the `/doctor` command, or using the `--debug` flag.

```
/doctor
```